A junior analyst on a sterling desk has been asked to run a swap curve review for the first time and is unsure what information he must have ready.

Only one input is mandatory for `/analyze-swap-curve`, a command in the partner-built LSEG Financial Analytics Plugin from the anthropics/financial-services GitHub repository. The currency is required, with examples such as EUR, USD, GBP, CHF and JPY. A reference rate index is optional, for example ESTR, SOFR, SONIA or TONA. A valuation date is also optional and defaults to today. The command's argument hint reads "<currency e.g. EUR> [index e.g. ESTR]", and the first step of its workflow asks the user for these inputs. For his sterling review he can type:

```
/analyze-swap-curve GBP SONIA
```

If he gives no valuation date, the analysis uses today's date.